**To move off our Zoom JWT app, I was going to delete it first and then set up the replacement. Is that the right order?**

It is the reverse of what the Zoom plugin's authentication guide, in Anthropic's knowledge-work-plugins repository, lays out. Deleting the deprecated JWT app is the final step. The guide gives five steps for migrating to Server-to-Server OAuth, the method meant for backend automation:

1. Create a new Server-to-Server OAuth app.
2. Request the same scopes, meaning the permissions such as `meeting:read` that the app uses.
3. Update your code to use the OAuth token endpoint.
4. Test thoroughly.
5. Delete the JWT app.

In this order the JWT app stays in place until the new app has been created, the code has been switched over and testing is done.